An 82% rate of Claude use among team members, measured against a 5% benchmark for the workforce overall, is one of two headline results in an Anthropic customer case study. The second result is that half the team, 50%, reached productivity gains of 10% or more. Both numbers describe the internal team at Section, a company that works on AI workforce transformation.